Bus timetables for a regional transit app are generated from long text files. A Python developer there wants Claude to repair a malformed one, and he wants any single look at a file held to 10,000 characters.

Claude's text editor tool handles this through the Messages API. In the Python SDK, the definition goes in the `tools` list of `client.messages.create(...)`, next to `model`, `max_tokens` and `messages`:

```python
client = anthropic.Anthropic()

response = client.messages.create(
    model="claude-opus-5-6",
    max_tokens=1024,
    tools=[
        {
            "type": "text_editor_20250728",
            "name": "str_replace_based_edit_tool",
            "max_characters": 10000,
        }
    ],
    messages=[
        {
            "role": "user",
            "content": "One row in route_12.txt is malformed. Can you fix it?",
        }
    ],
)
```

Here `type` selects the tool version, `name` is the tool's name, and `max_characters` is the optional limit on viewed file contents. That limit is compatible only with `text_editor_20250728` and later versions, and his own code applies the truncation when it runs a `view` command.